**Do all Claude stream deltas use `.text`?**

*I assumed every delta event has its content in `event.delta.text`. I'm adding thinking to my Python stream. Can I keep reading that one field?*

No, the field depends on the delta's type. With the Anthropic Python SDK, events where `event.type == "content_block_delta"` carry incremental content. For a `thinking_delta`, read `event.delta.thinking`; for a `text_delta`, read `event.delta.text`:

```python
thoughts, answer = [], []
with client.messages.stream(
    model="claude-opus-5-6",
    max_tokens=64000,
    thinking={"type": "adaptive", "display": "summarized"},
    messages=[{"role": "user", "content": "Analyze this problem"}]
) as stream:
    for event in stream:
        if event.type == "content_block_delta":
            if event.delta.type == "thinking_delta":
                thoughts.append(event.delta.thinking)
            elif event.delta.type == "text_delta":
                answer.append(event.delta.text)
```

On Claude Opus 5.6, the `"display": "summarized"` opt-in is needed because the thinking text is empty by default.